**Worked example: taking a workflow from draft to debugging with the Tines 3B connector**

Suppose a builder has added the Tines 3B connector to Claude and wants a new workflow that passes data to a third-party app. The work can stay in one conversation.

*Building.* The builder describes the workflow and asks Claude to create it. Claude can create the workflow, author its steps, edit them as the builder refines the idea, and run code in a sandbox to test them. Among the connector's tools are `create_workflow`, `edit_file`, `bash`, and `commit_changes`.

*Connecting the app.* One step needs the outside app, so the builder asks Claude to connect that step to it and test the connection. The connector supplies `connect_step_to_app`, `disconnect_step_from_app`, and `get_connector_docs` in this area.

*Saving and shipping.* Once the tests pass, Claude checkpoints the changes and publishes the workflow live. The outcome differs if the workflow sits in a git-synced space: there the changes publish as a pull request to the connected repo instead.

*Debugging.* Later the builder notices an unexpected result. Claude can trigger the workflow and inspect its runs, executions, outputs, and logs, with tools that include `execute`, `get_execution`, and `get_execution_logs`. The builder and Claude can then return to editing the steps and testing them in the sandbox.

*Reuse.* If part of the work would help elsewhere, the builder can ask Claude to create or publish a reusable Agent Skill. The tool list includes `create_skill`.